**Q: Code with Claude versus Code with Claude: Extended in San Francisco. What was the difference supposed to be?**

Anthropic summed it up in two sentences: "Code with Claude is where you hear what's new. Extended is where you see it in the wild." In that framing, the main event was the place to learn what was new, while Extended showed it in use. Code with Claude: Extended San Francisco, dated May 7, 2026, was just for independent developers and early-stage founders, and its program consisted of founder stories, builder deep-dives and laptops-open workshops from Anthropic's Applied AI team.